A release manager keeps seeing tickets closed as fixed and reopened the next morning because the patch broke something nearby. The last step of the Debugging Guide (`prompts/DEBUGGING_GUIDE.md`) in the archived `anthropics/riv2025-long-horizon-coding-agent-demo` repository deals with that gap. Step 7, "Verification After Fixes", tells the demo's coding agent: "Never assume a fix worked".

It then gives six actions in order:

1. Remove or comment out debug logs.
2. Test the specific issue.
3. Test related functionality.
4. Check for side effects.
5. Run integration tests.
6. Commit the working solution.

The testing widens from the original bug to related functionality, side effects and integration tests, and the commit comes after all of them. This matches one of the guide's anti-patterns, assuming without verifying, whose remedy is to always confirm with logs or tests.